**`server_tool_use.name: Input should be 'web_search', 'web_fetch', ...` on resume**

```text
messages.1.content.0.server_tool_use.name: Input should be 'web_search', 'web_fetch', ...
```

A 400 error like this one hit resumed Claude Code sessions before v2.1.246. Those versions took tool use that the Anthropic API doesn't accept, along with its result, from the saved session and sent it back to the API, so every turn of the resumed session failed. Run `claude update`, then resume the session again. Newer versions remove that content when connected directly to the Anthropic API.